Olu, a contractor building infrastructure for a publishing company, needs an access rule with logic that simple name-equals-value pairs can't capture. To get started, he tries an always-pass placeholder and plans to tighten it later. The request fails with a 400 error.

He was setting `match.condition` on the `anthropic_federation_rule` resource of the Anthropic Terraform provider, currently in public beta. That String attribute holds a CEL expression over the claims (the fields of the verified JWT), and it exists for logic the structural fields, `audience`, `claims` and `subject_prefix`, can't express. Three rules govern it. The expression must evaluate to a boolean. It may reference only the `claims` variable. A constant-true expression, such as `true`, is rejected with 400, which explains Olu's error. His fix is to write the real test against `claims` from the start, returning true or false depending on the token's contents.